# Why additions to a Claude Tag Bundle fail

A Claude Tag Bundle has four kinds of contents that the Claude Tag API manages: repositories, plugins, credentials and domain entries. The API is in beta and open only to Claude Enterprise organizations. When additions to a Bundle keep failing, the reason may lie with the organization, with GitHub or with a request that tried to add many plugins at once.

Two conditions of the organization block the same set of operations, namely adding repositories or plugins and adding or updating credentials or domain entries. They look different in a response. An organization that isn't enabled to run Claude's sessions in the cloud receives a `403` with an explicit code, `remote_sessions_not_enabled`, and should ask its Anthropic account team what it can change. An organization that stores data outside the US receives a `503` on each such attempt. That status usually signals a temporary problem, which makes this case easy to misread. Once limited retries have failed, the developer should stop and ask the account team whether the organization's data is stored outside the US.

A lasting `503` on repositories has another possible explanation. One of the GitHub organizations in the Bundle may be blocking Claude's GitHub App, for instance through an IP allowlist. If there is no such block and data location isn't the reason, the next step is to contact support.

For plugins, a `503` on a request that added many at once calls for dividing the work among several requests. A plugins request replaces the list and doesn't append to it, so each of the smaller requests includes everything currently in the list together with a few new plugins.